**The three inputs to `memories.create()`**

`client.beta.memory_stores.memories.create()` is the Python SDK call that adds a memory to a Claude Managed Agents memory store (beta). It is given the store's ID as the first argument, a `path` that says where the memory sits, and the `content` to save:

```python
mem = client.beta.memory_stores.memories.create(
    store.id,
    path="/preferences/formatting.md",
    content="Always use tabs, not spaces.",
)
```

The call does not overwrite. Once the memory exists, later changes go through `client.beta.memory_stores.memories.update()`, which targets it by `mem.id`.